**A colleague told me that the Theme Examples plugin shows fireworks when Claude says "merged". Is that true, and can I trigger them myself without waiting for it?**

Your colleague is right. With the Theme Examples plugin from the Claude marketplace, fireworks go off over the theme, meaning the animated backdrop behind the chat in the desktop app, when Claude says "merged". You can also set them off by hand with this command:

```
/fireworks
```

That gives the effect two triggers: the word "merged" coming from Claude, and the `/fireworks` command coming from you.